`ListInput` is the example Pydantic model for pagination in the Python MCP Server Implementation Guide of Anthropic's mcp-builder skill. It is meant for MCP tools that list resources and has two optional integer fields. `limit` is the maximum number of results to return: it defaults to 20 and must be between 1 and 100. `offset` is the number of results to skip: it defaults to 0 and cannot be negative.

```python
class ListInput(BaseModel):
    limit: Optional[int] = Field(default=20, description="Maximum results to return", ge=1, le=100)
    offset: Optional[int] = Field(default=0, description="Number of results to skip for pagination", ge=0)
```